**Does a tunnel operator need to study X.509 extension rules?**

Not when the certificates are generated automatically. In MCP tunnels on Claude Platform (research preview), a default deployment ends up with an RSA 4096-bit server certificate that has a wildcard Subject Alternative Name and lasts 90 days, plus an ECDSA P-256 certificate authority valid for 5 years. Both already comply, and both come from the setup component. The detailed rules on extensions, key sizes and signatures become a task only for an organization issuing tunnel certificates from its own PKI.